Priya leads a small backend team, and the AI agent they rely on keeps behaving differently because people change its written guidance whenever they like and nobody checks the edits. She wants the agent to get better over time without those changes going unseen.

A Code with Claude session on claude.com, about teaching agents to learn from your team, describes one approach. It presents an agent that improves itself daily by treating its instructions as code. The instructions are edited, reviewed and merged like any pull request (PR), the proposed change that developers examine before accepting it into a codebase.

For Priya, this means three steps her team already knows: an edit to the instructions is proposed, it is reviewed, and it is merged. The session page offers a recording to watch.